So that instructors can close a gap common to a whole class, Claude analyzes the entire cohort and brings shared misunderstandings to their attention. At the individual level, a teacher sees a live dashboard row for every student, each with a single-sentence cognitive summary, and clicking a student shows that person's specific interactions with Claude. These instructor features belong to Maieutic, the IDE that took third place in the Built with Opus 4.7 hackathon.